**A friend told me that Alma, the AI nutrition coach you can add to Claude, is really just meant for serious athletes. I only want to eat a bit better. Is it aimed at someone like me?**

Your friend has the audience too narrow. Alma's listing in the Claude marketplace says Alma is "Built for anyone serious about eating better, from everyday health optimizers to GLP-1 patients and performance athletes." Performance athletes are one of three groups the listing names, next to everyday health optimizers and GLP-1 patients. The stated audience is defined by being serious about eating better, and the three groups show the range of people the listing includes.